Suppose a person reads two example texts, or a larger set, and orders them from better to worse. A reinforcement learning process can use that ordering to steer a pretrained language model toward outputs similar to the higher-ranked examples. Ranking of this kind is what "human feedback" means in reinforcement learning from human feedback (RLHF), which Anthropic used in training Claude.